**The four levels of AI maturity in an investment firm**

Anthropic's guide "The AI Investment Firm" sets out an AI maturity curve, a model meant to show a firm where it stands today in its use of Claude and what it must do to reach the next level. The curve has four levels, which run in this order:

1. **Individual tasks.** People prompt Claude on single tasks, using connectors to their own tools. The way up is for senior people to write the team's methods down as skills.
2. **Team workflows.** The team's expertise exists as skills and plugins that everyone runs. To advance, the firm connects Claude to the team's systems, records baselines, and builds evals (evaluations) from the team's real work.
3. **Department KPIs.** Departments rebuild their workflows as plugins or managed agents tied to a KPI (key performance indicator). Claude does the work and a person checks it. Advancing requires two things: evals showing that the agent meets the owner's standard, and governance covering who publishes skills, what data each workflow reaches, and who owns the results.
4. **Core business processes.** Claude runs the process. A person reviews the exceptions and approves the results before anyone acts on them.

The guide describes the end state as Claude running a process end to end, while a person checks the exceptions along with a sample of the rest.